**Q: In the Claude Cookbook's fraud-review example for Claude Managed Agents, who signs the payment mandates, and is the signing key saved in MongoDB?**

The Python notebook signs them, and the key is not saved in the database. The notebook plays the "Trusted Surface" role for AP2 (Agent Payments Protocol): it generates a fresh keypair on each run and attaches signed mandates to the pending cases.

```python
from cryptography.hazmat.primitives.asymmetric import ec

ts_private_key = ec.generate_private_key(ec.SECP256R1())
mandates = attach_mandates(coll, PENDING, agent_pk=AGENT_PK, ts_private_key=ts_private_key)
```

`PENDING` lists the five transaction IDs under review, `AGENT_PK` is the hex-encoded public key, and `coll` is the MongoDB collection. The private key stays in local Python state and never reaches the agent, a tool result or the database.